**We'd prefer not to wire up Workload Identity Federation for our cluster. Can we still run MCP tunnels with the Helm chart, and what do we give up?**

You can. MCP tunnels on Claude Platform (research preview) support manual provisioning in Anthropic's Helm chart 2.1.0:

```yaml
setup:
  enabled: false
```

In this mode the chart makes no API calls, and the setup component that would otherwise fetch the token and generate certificates does not run. The cert-renew CronJob is absent as well, so signing a fresh server certificate at renewal time falls to you. You create the tunnel in the Claude Console, get its token there, and record the domain from its detail page. You then generate a CA and server certificate, register the CA in the Console, and supply the credentials as Kubernetes Secrets.